A single tool appears in the Tools list of one flight-search plugin on the Claude marketplace at claude.com, and its identifier is `search_flights`. No other tool is shown alongside it. The plugin that lists this tool is GoVola, which can be added to Claude to look for flight offers across airlines.